The built-in browser for Claude Desktop on third-party (3P) was announced as available in Anthropic's Claude changelog on Sep 17, 2026. Third-party (3P) refers to the form of Claude Desktop that sends model inference through a provider the organization configures. According to the entry, admins can turn the browser on for two kinds of session, Cowork and Code. The changelog filed the item under the product Claude, the surface Desktop, and the department IT and admins.